`batch_users` is the resource name in the granular OAuth scopes for Zoom Phone batch user operations. `phone:write:batch_users` goes with the "Batch add users" endpoint, and `phone:update:batch_users` goes with "Update multiple users' properties in batch". In the Zoom plugin's `granular-scopes.md`, held in Anthropic's knowledge-work-plugins repository, both are listed only with an `:admin` or `:master` suffix, and neither has an unsuffixed form.